Prompt-cache reads keep collapsing for a car-rental support bot on the Claude API. Two habits are behind it: an experiment flips conversations between two models partway through, and a helper sorts the top-level `tools` list by recent use before each call.

Each habit invalidates all three cache tiers: tools, system and messages. A model switch does so, and so does any change to the top-level tool definitions, whether a tool is added, removed or merely moved to another position. These two kinds of change are the only ones that force a full rebuild on every model.

The team should assign a model once per conversation and send the tools in one fixed order. For real additions and removals, `tool_addition` and `tool_removal` blocks preserve the cache on supported models, such as Claude Opus 5.5 but not Claude Sonnet 5, behind `mid-conversation-tool-changes-2026-07-01` or `inline-tools-2026-09-15`.